**The OS refused the write and my agent loop died**

*Our service account can't write to `build/`. Claude issued a `create` command there through `str_replace_based_edit_tool`, Python raised an exception, and the whole conversation stopped. What should have happened?*

Your handler should catch the failure and report it to Claude as a tool error. The text editor tool on the Claude API runs in your own environment, so filesystem permission problems surface in your code. Whether the problem arises while creating, reading or modifying a file, return a `tool_result` block with `"is_error": true` and a message that describes it:

```json
{
  "role": "user",
  "content": [
    {
      "type": "tool_result",
      "tool_use_id": "toolu_01A09q90qw90lq917835lq9",
      "content": "Error: Permission denied. Cannot write to file.",
      "is_error": true
    }
  ]
}
```

The `tool_use_id` is the `id` from Claude's `tool_use` block.